A developer writing a native iOS app may want video sessions with a fully custom interface, session authentication based on tokens, and media and participant handling driven by events. That work uses the Zoom Video SDK for iOS. In Anthropic's `knowledge-work-plugins` repository on GitHub, the partner-built Zoom plugin for Claude covers this case with a dedicated skill, whose name is `zoom-video-sdk-ios`.